**Q: Strange one: since bumping the `anthropic` Python SDK to 1.x, our Claude API calls have disappeared from tracing. No errors, everything imports. What happened?**

Your tracing tool probably works by patching `httpx`, and SDK 1.x sends its requests through `httpx2`, a fork of that library. Tools that observe or stub HTTP by patching `httpx` keep importing fine but silently stop seeing the SDK's requests, so nothing fails loudly.

This affects OpenTelemetry's `HTTPXClientInstrumentor` and Sentry's `httpx` integration, along with the test tools `respx`, `pytest-httpx` and `vcrpy`. Check your test setup as well as your tracing.

To restore visibility, call `httpx2.alias_httpx()` before those libraries or `httpx` are imported. It makes `import httpx` resolve to `httpx2` for the whole process. For instrumentation, put it at the top of the application entry point.